A safe boundary between summarized and retained turns meets two conditions on the Claude API: the retained turns come straight after the summarized ones, and the first retained message is not mergeable into the last summarized one. Merging would happen if the two shared a role, or if the retained message had `role: "system"`. Reusing an earlier request's message list unchanged produces such a boundary. For that reason, on-demand compaction (beta `compact-2026-09-04`) must be given exactly the `messages` of a request already sent.